**Get Cost By Dimension on Claude Platform on AWS**

Get Cost By Dimension, the beta endpoint that returns cost in USD broken out by dimension, is reached on Claude Platform on AWS through a regional host, `aws-external-anthropic.$AWS_REGION.api.aws`. The curl request is signed with SigV4 using AWS credentials, and it also sends the session token in `x-amz-security-token` and the workspace in `anthropic-workspace-id`.

```bash
curl -G https://aws-external-anthropic.$AWS_REGION.api.aws/v1/organizations/analytics/cost \
    -H 'anthropic-version: 2026-10-21' \
    -H 'anthropic-beta: analytics-usage-cost-2026-08-24' \
    --aws-sigv4 "aws:amz:$AWS_REGION:aws-external-anthropic" \
    --user "$AWS_ACCESS_KEY_ID:$AWS_SECRET_ACCESS_KEY" \
    -H "x-amz-security-token: $AWS_SESSION_TOKEN" \
    -H "anthropic-workspace-id: $ANTHROPIC_AWS_WORKSPACE_ID" \
    -d 'starting_at=2026-09-01T00:00:00Z'
```